# Design note: cutting off access after a sandbox compromise (self-hosted Claude Managed Agents)

Code in a compromised sandbox can freeze its worker and continue to use the sandbox's network access. For that reason an administrator, working with an administrator's credential and a terminal prepared as for pausing an agent, stops the sandbox manually on suspicion of compromise, or when the session still reads `pausing` a minute on. Killing the sandbox is followed by steps that deal with tokens, keys and open streams.

**The worker's token.** Each session has a work item, an entry in its environment's queue. Force-stopping it ends the worker's token for that session. In the Anthropic Python SDK:

```python
client = Anthropic()

work = client.beta.environments.work.stop(
    "sesn_local_011CZkZAtmR3yMPDzynEDxu7",
    environment_id="env_local_01595EKxaaTTGwwY3kyXdtbs",
    force=True,
)
print(work.state)
```

Confirm that the state is `stopped`. If the session has been deleted, the call fails with `404`.

**Readable credentials.** Every credential within the sandbox's reach is revoked and replaced, for instance the environment key belonging to a worker that polls for work. The server API key deserves particular care, because code in possession of it can unpause agents.

**Streams that are already open.** How long an event stream survives depends on what opened it:

| Opened with | How long it can last |
|---|---|
| A leaked key or worker token | Until the servers are restarted |
| A single sign-on token | Until one minute after the token expires |

A restart is therefore the way to be sure that streams of the first kind are closed, and it carries a risk of its own: restarting erases a server that has no database. Find out whether your servers have a database before you restart them.